On his first week at a logistics firm, a backend developer is told that the shipment data lives "somewhere in ClickHouse Cloud." He doesn't know which service holds it, which database, or what columns the tables have. The ClickHouse plugin for Claude Code addresses this kind of orientation problem. It connects Claude to a user's ClickHouse Cloud databases, and it lets the user browse four levels of structure: organizations, services, databases and table schemas. All of this happens through natural conversation, so the developer can ask in plain language. He might begin by asking which organizations and services exist, then ask for the databases in the service that looks relevant, and finally ask to see the schema of the tables there.